Lesson 33 of AI Fluency for Scientists, the beta Claude Academy course, is titled "Push the visualization capabilities: ask what it can show you" and takes 5 minutes. It teaches that AI can make things a scientist would not have the time or skills to make, such as detailed 3D renderings, animations and interactive figures. The key takeaway: before telling an AI what to make, ask what it could make, since you can't ask for what you don't know is possible.